A backend developer at a pharmacy software firm works in her terminal all day and wants to see for herself that her coding assistant has picked up the company's HIPAA setup. So far she has relied on a message from IT.

Claude Code (local mode), which means Claude Code in the terminal and in the Code tab of Claude Desktop, has a check for this. She restarts Claude Code and runs:

```
/status
```

The **Organization configuration** line should list HIPAA.

The result has a limit. It confirms local coverage only, and it doesn't confirm that her Enterprise organization has the unified HIPAA configuration applied. That is shown in Organization settings > Data and privacy. Terminal coverage also requires signing in with her Claude Enterprise account, with Claude Code connecting directly to Anthropic.